**Reading the result of a Claude Tag Bundle edit**

After a successful edit of a Claude Tag Bundle (a named set of access for Claude in Slack), the 200 response includes the three editable fields, `display_name`, `description` and `instructions`. Alongside them are `id`, the timestamps `created_at` and `updated_at`, and `type` with the value `"bundle"`. This is the `BetaClaudeTagBundle` object, the return value of the beta Update Bundle endpoint in the Claude API.